**Q: Code review question. A junior on my team put the name of a Claude beta feature in the URL of a `POST /v1/messages` call. That looks wrong to me, but what is the right place?**

The beta's name goes in a request header called `anthropic-beta`, next to the usual authentication, version and content-type headers. A raw HTTP request to the Claude API that opts into one beta looks like this:

```http
POST /v1/messages
Authorization: Bearer YOUR_API_KEY
anthropic-version: 2026-10-21
anthropic-beta: BETA_FEATURE_NAME
content-type: application/json
```

Replace `BETA_FEATURE_NAME` with the exact string that the feature's own documentation gives. Copy it rather than guessing, because an invalid beta name, or a beta that your organization has no access to, produces a `400` error.